The Primary Owner is the person an organization designates to manage Work accounts on its Claude for Work plan, meaning a Team or Enterprise plan. A Work account is a member's account associated with that plan. The Primary Owner manages each member's Work account together with all data associated with it, which includes the ability to request access to the member's user data through data exports.